**I logged in to Claude Code with my claude.ai account months ago. Now my company has me sign in to its Claude apps gateway. Which login do my model requests use?**

They use the gateway's. Once a session is signed in to a Claude apps gateway through `/login`, Claude Code authenticates model requests with the gateway token. It uses that token instead of an earlier claude.ai login and instead of Anthropic profiles.

API key credentials are a separate matter. On a machine whose managed settings set `forceLoginMethod` and `forceLoginGatewayUrl`, a session that authenticates with `ANTHROPIC_API_KEY`, `ANTHROPIC_AUTH_TOKEN`, or `apiKeyHelper` exits at startup.